Most of the anthropic-sdk-python codebase is generated from the OpenAPI spec, and the spec's descriptions are Markdown, so the generated docstrings are Markdown as well. Docstrings and comments that contributors write follow the same format in order to match. In practice, arguments sit beneath an `Args:` heading, links take the form `[text](url)`, examples are fenced code blocks, and single backticks surround identifiers and literals. The repository's `CLAUDE.md` files this under the heading "Markdown, not reStructuredText".